**Org-level spend limit in the Claude Enterprise seat migration**

The org-level spend limit is the hard ceiling for spend controls in Claude Enterprise: when it is hit, all users lose access. A limit that was set on usage credits, for example $10,000, carries over when Standard and Premium seats become Claude Enterprise seats. After the migration it applies to all consumption, not just usage credits. Admins may therefore want to increase it before migration, especially if the cap is low.